**Q: What was Capitec's AI plan going into 2026?**

Capitec, one of South Africa's largest banks by client volume, entered 2026 convinced that AI could shift its engineers' time away from support and toward building products. According to Anthropic's Claude case study, the bank chose six experiments to find out how. None of them could start until Capitec had answered a harder question: how could a bank let a model near its production systems without risking a database-driven outage? That problem had to be worked out first, before any of the six experiments ran.